$500 is the ceiling on the single monthly balance into which a team's Claude API credits from all seats are combined. However many seats the organization holds, the pool does not go above that amount. This cap belongs to the monthly API credits included with the Claude Team plan, and the API usage involved never gets billed to the Claude plan.